**MCP Inspector with published servers**

The MCP Inspector inspects a published Model Context Protocol (MCP) server when the command that launches the server is passed as the Inspector's arguments. For an npm package that command can begin with `npx`, and for a PyPI package with `uvx`. Read the server's own README first, because each server requires different commands and arguments.

```bash
# npm package
npx -y @modelcontextprotocol/inspector npx @modelcontextprotocol/server-filesystem ~/Desktop

# PyPI package
npx @modelcontextprotocol/inspector uvx mcp-server-git --repository ~/code/mcp/servers.git
```